Tom coaches a youth swim team and wants Claude to pull meet schedules from the league's members-only site without him retyping his details weekly. He has searched for a place to enter them in advance.

With Claude's saved logins (beta, rolling out gradually on Pro, Max, and Ultra plans in the US), saving happens during a real sign-in:

1. Tom asks Claude for something that requires signing in, such as fetching the schedule.
2. A sign-in card appears; he opens its form and enters his username and password.
3. He checks "Save for next time" and selects "Continue."
4. He picks a permission mode, "Ask every time" or "Always allow."
5. He finishes with "Save and sign in" or "Always allow and sign in."

For a site he needs only once, he can leave the box unchecked or select "Sign in without saving."